`stop_reason.type` is read on two idle events by the Claude Managed Agents (beta) TypeScript reference custom tool loop, with different reach:

```typescript
case "session.thread_status_idle":
  if (event.stop_reason.type !== "requires_action") dropThread(event.session_thread_id);
  break;
case "session.status_idle":
  done = event.stop_reason.type !== "requires_action";
  if (done) calls.clear();
  break;
```

At session level, any value but `"requires_action"` ends the turn and clears all calls. At thread level, `dropThread` removes only that thread's calls, as it also does on `session.thread_status_terminated`, because a subagent call closed by the server can show up merely as a thread status.